Amazon Bedrock is the channel through which LG CNS reaches Claude. It lets the LG CNS team run Claude inside the AWS security configurations that its enterprise customers already have in place. For clients in regulated industries such as financial services, this changed the adoption discussion. Hyosup Bae of LG CNS said: "The conversation shifts from 'Can we trust this model?' to 'How can we use a technology that is already within our security boundary?'"